A finance controller at an importing company pays suppliers in several currencies and shares the ledger with four colleagues. Before looking further at any accounting add-on for Claude, he needs to know which reporting standards it is oriented to, whether it handles more than one currency, and whether it assumes a single person is doing the books.

The Claude marketplace listing for the Jaz Accounting plugin addresses all three points in one sentence: "IFRS-first, multi-currency, multi-user by default." By the listing's own description, then, Jaz Accounting puts IFRS first, works across multiple currencies, and supports multiple users. The phrase matches his situation on each count, though it is the listing's claim about the plugin, stated in those few words.